# Before and after: making a Claude Code plugin hook portable

A plugin bundles a Node formatting script and eslint, and runs them as Claude Code command hooks. The first formatter handler is in shell form, meaning that it has no `args` and a shell parses the string. The quotes protect plugin paths that contain spaces or special characters:

```json
{
  "type": "command",
  "command": "node \"${CLAUDE_PLUGIN_ROOT}\"/scripts/format.js --fix"
}
```

An attempted conversion to exec form, where `args` is set and no shell is involved, leaves the script name in the wrong place:

```json
{
  "type": "command",
  "command": "node format.js",
  "args": ["--fix"]
}
```

Claude Code logs a warning here. A bare name with whitespace next to `args` will fail to spawn, since exec form treats `command` as the executable name or path only. Spaces alone aren't the problem: `C:\Program Files\nodejs\node.exe` is one valid executable and triggers no warning. The corrected handler moves the script into `args` and needs no quoting:

```json
{
  "type": "command",
  "command": "node",
  "args": ["${CLAUDE_PLUGIN_ROOT}/scripts/format.js", "--fix"]
}
```

The eslint handler has a Windows-specific obstacle. What npm, npx and eslint place in `node_modules/.bin` are `.cmd` and `.bat` shims, and exec form on Windows can spawn only real executables such as a `.exe`. Shell form can run a shim by name. To stay in exec form on every platform, point `node` at the script behind the shim:

```json
{
  "type": "command",
  "command": "node",
  "args": ["${CLAUDE_PLUGIN_ROOT}/node_modules/eslint/bin/eslint.js"]
}
```